**Q: My colleague says the Marketing plugin for Claude ships with eight skills. Is that count right, and what are they called?**

A: Your colleague has it right. The Marketing plugin for Claude includes eight skills, each covering one kind of marketing task:

- brand-review
- campaign-plan
- competitive-brief
- content-creation
- draft-content
- email-sequence
- performance-report
- seo-audit

Two of them, content-creation and draft-content, draft content such as blog posts and press releases. The email-sequence skill designs multi-email sequences, and campaign-plan produces campaign briefs. For checking and analysis, brand-review tests content against your brand voice, competitive-brief compares you with competitors, performance-report summarizes marketing results, and seo-audit examines a site's search engine optimization.